**Q: I run a customer success group on HubSpot. Has anyone described using Claude for call prep with it?**

Yes, a customer quoted in Anthropic's Sheets, Whiteboards and Interactive Connectors announcement did. The customer said its CSMs (customer success managers) have the context they need to arrive prepared for every call. In its words, "Live dashboards in Claude pull from HubSpot to show what matters for each call and which customers to reach out to next, and follow-up emails are drafted within 30 minutes of a call ending." The customer added that work which used to take hours every week now runs in the background.